**Compliance API 503, "The local-sessions index is temporarily unavailable." Skip the page or retry?**

Retry the same page. The full message is "The local-sessions index is temporarily unavailable. Try again shortly.", and it arrives with type `overloaded_error`. It tells you that listings of local sessions (sessions that run on users' machines) can't be served for a short time, because of load or a backend condition. The failure is transient.

Use exponential backoff, which for transient Compliance API server errors starts at 1 second and doubles up to 60 seconds. Leave your `page` cursor, the pagination value you sent, exactly where it was. The failed request delivered no data, so there is nothing to move past.